The `send_as` keys under `inference.credentials` define the request header that carries the model gateway credential from a self-hosted Claude Managed Agents server with `inference.provider: gateway`. `send_as.header` names the header and defaults to `Authorization`. `send_as.scheme` is the word placed before the credential and defaults to `Bearer`. That default holds only for `Authorization`; any other header has no scheme by default. The settings below send `X-Gateway-Auth: Bearer <credential>`.

```yaml
inference:
  credentials:
    send_as:
      header: X-Gateway-Auth
      scheme: Bearer
```